During review of a language-tutoring app, a colleague asks the developer whether a particular Claude API feature keeps anything after the response comes back. The feature's rating is neither a plain yes nor a no, and the developer had been planning to drop the feature out of uncertainty.

The rating is "Yes (qualified)", one of three values in Anthropic's feature eligibility tables for Legacy ZDR (legacy zero data retention), EFS ZDR (Enterprise Frontier Safeguards, in beta) and HIPAA readiness. It means that the prompts and Claude's outputs are not stored. A bounded technical artifact, which the feature needs in order to function, is retained briefly. The table's Details column names that artifact, so the developer reads that entry to answer the question. Anthropic purges retained data on the shortest practical time to live and never uses it for model training without express permission.